**Discard** and **Save changes** both clear pending edits on the **Settings** tab of a Linked billing app (Claude Platform OAuth, beta). The Claude Console requires one of them before it lets you remove a saved test user while edits are outstanding. After that, remove the address from the **Test users** list and click **Remove** when asked; no further save is needed. Removal ends every connection that the person approved.